`GET /v1/organizations/analytics/cost` and `GET /v1/organizations/analytics/usage` are report endpoints of Anthropic's Usage and Cost Analytics API. Used together, they yield an organization's effective realized per-token rates for the Claude API: divide the amounts from the cost endpoint by the matching token counts from the usage endpoint, with both reads covering the same date range. This derivation is a fallback for when the Pricing page can't be fetched. It needs a credential for the Usage and Cost Analytics API, which individual accounts do not have.